**Q: How much weight should I put on the trial numbers in the code-modernization plugin's README?**

Read them as typical, not exact; the README for Anthropic's Claude Code plugin says so itself. The commands were run headlessly on public codebases while the plugin was built, and wherever a human decision was needed, such as approving a plan or accepting a difference, the tester played that person. A second run of the same command can give different counts: the security scan of the osCommerce code found 48 confirmed findings and then 52.

Some runs also stopped early because of the test machine, which refused to run any freshly compiled program and whose package index refused installs. The plugin reported those limits and did not work around them.